**The `claude()` shell function for WSL1**

```bash
claude() {
  /lib64/ld-linux-x86-64.so.2 "$(readlink -f "$HOME/.local/bin/claude")" "$@"
}
```

This function runs the Claude Code binary through the dynamic linker, which works around the `cannot execute binary file: Exec format error` failure on WSL1. Add it to `~/.bashrc` inside WSL, and replace the path if your home directory differs. Afterward, run `source ~/.bashrc` and try `claude` again. It is meant for people who need to remain on WSL1, since converting the distribution to WSL2 is the cleanest fix.